Anthropic's Small Business plugin has a month-end-prep skill whose worked P&L (profit-and-loss) example holds that a good narrative names the specific product that drove sales. A generic reference to "top sellers" is what it contrasts this with. The sample narrative, written for the owner of Cascade Candle Co. about March 2024, identifies the Lavender + Sage three-pack by name and says it accounted for roughly a third of units.